# Worked example: SSH connections and session controls in Claude Desktop

An administrator wants developers to use an SSH host in Claude Desktop's Code tab, with local sessions and WSL sessions turned off. Four keys are relevant. Version 4.23118.0 (2026-11-05) added them to the configuration reference, although earlier versions already read them.

| MDM key | Type | Purpose | JSON parent |
| - | - | - | - |
| `disableDesktopLocalSessions` | `boolean` | Disable local Code sessions | `codeSurface` |
| `sshConfigs` (Beta) | `object[]` | SSH connections | `codeSurface` |
| `disableWslSessions` | `boolean` | Block WSL sessions | `workspace` |
| `claudeCodeProcessWrapperEnabled` | `boolean` | Use Claude Code's corporate launcher | `workspace` |

The administrator writes this JSON for a bootstrap server:

```json
{
  "codeSurface": {
    "disableDesktopLocalSessions": true,
    "sshConfigs": [
      {
        "id": "build-1",
        "name": "Build server",
        "sshHost": "build1.example.com",
        "sshPort": 22,
        "sshIdentityFile": "~/.ssh/build_key"
      }
    ]
  },
  "workspace": {
    "claudeCodeProcessWrapperEnabled": true
  }
}
```

Each object in the Beta `sshConfigs` array describes one connection. Four members are strings: `id`, `name`, `sshHost` and `sshIdentityFile`. The fifth, `sshPort`, is an integer, so `22` appears without quotes. A second host would be a second object in the same array.

The file leaves out `disableWslSessions` on purpose. That key has a JSON position under `workspace`, but the v4.23118.0 notes stated that Claude Desktop takes it from an MDM profile and nowhere else. A value served by this bootstrap server would be ignored, and so would one from the Admin Console or a local configuration file. To block WSL sessions, the administrator sets `disableWslSessions` to `true` in the MDM profile.